Code Review, in the generally available version that Anthropic offers to Claude Team and Enterprise organizations, is described by Anthropic as producing better findings. A finding is the write-up of an issue that a review turns up. Anthropic says Code Review "finds more of the bugs that matter," and that its findings are clear and concise. Each one covers three things in a few sentences: the problem, what triggers it, and the fix.